Operations staff at a ferry company use a small internal form to tell Anthropic where to send alerts. One address is refused every time, and the form displays only "Something went wrong," because it discards the response body.

Behind the form is `POST /v1/organizations/webhooks`, the Admin API request that creates an organization webhook endpoint, meaning a URL that receives events about the organization. The feature is in beta on the Claude API and needs the `anthropic-beta: webhooks-2026-10-07` header. An endpoint's `url` has to meet the rules for that field. A request whose `url` breaks them is rejected with a `400`, and the error message states what is wrong.

Showing that message next to the address box lets staff correct the entry and resubmit. Other problems, such as an unaccepted event type, also return `400`, so the status code alone doesn't identify the `url` as the cause.